**Which setups are allowed into the final pick of a latency search on the Claude API?**

Only eligible ones, and eligibility has three conditions. The unit being judged is a configuration (a model, effort and thinking setting) together with the combination of changes it carries. It must clear the quality bar on the eval. It must hold any limit set on the second wait, the additional wait measure tracked besides the chosen one. It must also sit within the cost limit per task, which is a separate decision from the budget for measuring. A setup that misses any one of these is excluded however fast it ran. The two final results are both drawn from the eligible set, ranked by speed on the chosen wait.